**`/goal` check-ins in Claude Code 2.1.236**

`/goal` gained automatic check-ins in Claude Code 2.1.236, released on August 19, 2026. The change applied to an idle session whose goal is parked behind long-running background work. Such a session began checking in by itself after 30 minutes, then 1 hour, then 2 hours. Before this release, the session waited for the user to return.